Getting from a bond identifier to a finished relative value report takes six steps in the LSEG Financial Analytics Plugin. Once the identifiers are gathered, `bond_price` supplies pricing, `interest_rate_curve` supplies the risk-free yield curve, `credit_curve` supplies the credit spread curve, and `yieldbook_scenario` runs the scenario analysis, in that order. Synthesizing the report is the sixth and final step. This sequence is the workflow of the plugin's `/analyze-bond-rv` command.